# `omitResource` in Claude Desktop managed MCP OAuth settings

`omitResource` was added to the `oauth` object of remote `managedMcpServers` entries in Claude Desktop v4.29.0 (2026-10-27). Set it to `true` when the identity provider rejects the OAuth `resource` parameter, which Microsoft Entra ID reports as AADSTS9010010.

```json
"omitResource": true
```

The setting needs the entry's client ID, a scope that names the API, and exactly one sign-in server. That sign-in server is a tenant ID, one authorization server, or an authorization URL together with a token URL. Without these, Claude Desktop does not load the MCP server.